To handle fallback after a Claude API refusal inside the application, on the client side, a developer has two things to learn in the chosen SDK language: how to register middleware and how to work with fallback state. Both are demonstrated by runnable programs that Anthropic ships for every SDK language other than Rust. They are the refusal-fallback examples, located in the `examples/` directory of each SDK's GitHub repository.